A Claude Enterprise administrator who wants to see a Plugin's components and the outcome of its content scan finds both in one Plugin object. In a sample, the Plugin lists a component whose `name` is `review-pr` and whose `type` is `skill`, with a `description` beside them, inside the `components` array. The scan shows a `status` of `completed`, an `assessment` of `warn` and a `reason` of `credential_exposure`, inside the `content_scan` object. The Claude API returns that object from Get Plugin, `GET /v1/organizations/plugins/{plugin_id}`, in the Plugins API.